Helix is a Kafka-comparable streaming service built at Datadog, with Claude Code doing most of the construction and one human steering it. Sesh Nalla, Datadog's VP of engineering, said the system was fully functional in a few days and that shadowing it showed opportunities where it could be 2x to 5x cheaper. Reaching production was slower: operational hardening came only over time and from more than one person. As of the claude.com article dated July 21, 2026, Helix was still rolling out.